**Q: I'm guessing the LaunchDarkly plugin for Claude talks to a server LaunchDarkly hosts, rather than one I run myself. Have I got that right?**

You have. The LaunchDarkly plugin connects Claude to LaunchDarkly's hosted MCP server, at mcp.launchdarkly.com. On top of that connection, it adds two sets of skills: CodeControl, which deals with feature flags and releases in your code, and AgentControl, which deals with the configs behind your AI agents. The plugin's marketplace listing describes the purpose of the combination as letting you control releases, experiments, and AI behavior in production without leaving your editor.